A DevOps lead generates his team's Claude Code settings file from a script that appends new entries on every run and never removes old ones. After a year of this, Claude Code rejects the file:

```
Error: Settings file exceeds the 2MiB limit
```

Claude Code limits a settings file to 2 MiB, and a larger file produces this error. The complaint is about size, so he should begin by checking how large the generated file has become. The fix is to bring it within 2 MiB. In his case that means removing duplicate and obsolete entries and changing the script so that it rewrites the file instead of adding to it forever. A size check in the script, failing when the output passes 2 MiB, would catch the problem before his teammates see it.